Claude Code was first a short demo that an engineer posted to get feedback, according to Anthropic's December 9, 2026 announcement of the Explore page. Anthropic offered it as an example of how a lot of its projects start: someone posts work in Slack, often before it's done, and says why they made it, and others try it and some make their own. The announcement also said that the Anthropic team building artifacts, things made by describing them to Claude, runs its weekly meeting in an artifact.